**Plugin version history and sensitive files**

Version history for organization plugins on Claude's Team and Enterprise plans keeps every version of a plugin. Uploading a corrected version doesn't remove a file from the earlier ones, and reverting doesn't either. The way to take a file or sensitive information out of all versions is to delete the plugin and add it again. If the plugin contained a password or key, change that credential before anything else, since people may already have a copy.